Owen builds a small server for his office's shared documents and calls it `workspace`. The `claude mcp add` command refuses it with an error. He then writes the entry into his configuration by hand, and the server still never loads.

The name is the problem. Claude Code reserves the names of its built-in MCP (Model Context Protocol) servers, including `workspace`, `claude-in-chrome`, `computer-use`, `Claude Preview`, and `Claude Browser`. The last two both name the built-in server that the Claude Code desktop app's preview pane uses. `claude mcp add` rejects a reserved name, and a configured server that has one is skipped at load time with a warning asking for a rename.

Owen renames the hand-written entry, or deletes it and adds the server under a name of his own:

```bash
claude mcp add --transport http office-docs https://mcp.example.com/mcp
```